**What does the legal plugin's morning brief take from our contract system and our sales system?**

Those are the CLM (contract lifecycle management system) and the CRM (customer relationship management system), and each is checked only if connected. For `/brief daily`, the `/brief` skill in the legal plugin of Anthropic's anthropics/knowledge-work-plugins repository tells Claude to look in the CLM for three things: contracts awaiting review or signature, expiration dates approaching in the next 30 days, and newly executed agreements.

From the CRM, Claude is told to pick up two things: deals moving to stages that require legal involvement, and new opportunities flagged for legal review.